**Specification: a turn builder for agents on Claude Sonnet 5.5 and Claude Haiku 5.5**

*Scope.* A Python function that assembles the messages sent to the Claude Messages API after the application has run a round of tools.

*Inputs.* The round's `tool_result` blocks, any words the user typed while the tools ran, and an optional reminder from the application.

*Requirement 1: user words go in the user message.* Claude Sonnet 5.5 and Claude Haiku 5.5 are trained to resist prompt injection through tool results. A system message directly after a tool result might be treated as untrusted text and ignored. The user's words must be added as a `text` block after the last `tool_result`, in the same `user` message.

*Requirement 2: notices go in a system message.* Reminders and other application notices follow that `user` message as a `role: "system"` message. A notice and the user's words must never share a block.

*Requirement 3: reminders are appended, and old copies stay.* Setting `clear_at` to `"next_user_message"` makes a reminder turn-scoped, so only copies after the last user message reach the model. This is a beta feature, offered on the same models and platforms as other mid-conversation system messages, and the request must carry the `mid-conversation-system-clear-at-2026-08-21` header.

*Requirement 4: the reminder is optional per round.* Claude Sonnet 5.5 might ignore a reminder that follows every tool result, so callers on that model pass one less often.

```python
def append_round(messages, tool_results, user_words=None, reminder=None):
    content = list(tool_results)
    if user_words:
        content.append({"type": "text", "text": user_words})
    messages.append({"role": "user", "content": content})
    if reminder:
        messages.append({
            "role": "system",
            "clear_at": "next_user_message",
            "content": reminder,
        })
```